**Working Python example for continuing a forked Claude Agent SDK session?**

Put the fork's ID in the `resume` option, run `query()`, and read the final text from the `ResultMessage`:

```python
resume_opts = ClaudeAgentOptions(
    model=MODEL,
    cwd=DEMO_DIR,
    max_turns=1,
    allowed_tools=[],
    setting_sources=[],
    permission_mode="default",
    resume=fork.session_id,
)

async for msg in query(
    prompt="Those were okay. Give me three more names, but punnier.",
    options=resume_opts,
):
    if isinstance(msg, ResultMessage):
        print(msg.result)
```

`fork` is the object that `fork_session()` returned (available in `claude-agent-sdk` v0.1.51 or later), and `DEMO_DIR` is the project directory that holds the session. `MODEL` is your model ID: Anthropic's cookbook demo uses `"claude-haiku-5-5"` to keep short sessions cheap and fast, and a real product should use whichever model fits its agent.